**Usage and Cost Analytics API: one integration for two organization types**

The Usage and Cost Analytics API (beta) serves Claude Console and Claude Enterprise organizations through the same endpoints, parameters and response fields. Its endpoints are `/analytics/usage` and `/analytics/cost`. A team that needs figures from both kinds of organization should build here and not on the legacy Claude Enterprise reports (`usage_report`, `cost_report`, `user_usage_report`, `user_cost_report`). These endpoints can also split a Claude Enterprise organization's usage and cost by claude.ai project and project tag, provided the organization has access to project tags.